**Access request form, completed: credentials for a project tagging service**

**Service:** a job that sets project tags (beta) on claude.ai projects in our Claude Enterprise organization, so that usage and cost reports group by `cost_code`. Our organization already has access to project tags.

**Item 1, for the primary owner.** Please create an Enterprise Admin API key in claude.ai. It must be created in the organization that holds the projects we are tagging.

**Scopes requested, with justification:**

| Scope | Why the service needs it |
|---|---|
| `read:project_tags` | Covers `GET` requests to the project tag endpoints |
| `write:project_tags` | Covers `POST` requests to the project tag endpoints |
| `read:analytics` | The service gets project IDs from the Analytics API |

**Why all three at once:** an Admin API key keeps the scopes it was created with, and none can be added afterward. A service that found its project IDs elsewhere could omit `read:analytics`. Ours can't, so that scope has to be on the key from the start.

**Item 2, for any organization owner.** Please create the tag key `cost_code`. A tag key is the category that reports group by. It is created under **Organization settings**, on the page at https://claude.ai/admin-settings/tags.

**Beta acknowledgment.** Every request to these endpoints has to send `ce-project-tags-2026-10-09` in the beta header. The service will use an SDK, which adds that value for us, and we will install the latest SDK version as required. The same holds for anyone on the team who uses the `ant` CLI: it sends the header, and it must be the latest version.